# Worked example: a long build job spans two compactions

A coding agent on `claude-opus-5-6` runs on a Claude API message thread with threshold compaction (beta). Its requests carry the `compact_20260112` edit with `pause_after_compaction` set to `true`. One tool is async, meaning a single call can return several `tool_result` blocks.

**The build starts.** Claude calls the build tool, and the application sends a `tool_result` with `status: "running"`.

**First compaction.** A continue request reaches the token trigger, and the response has a `compaction` block with a summary. Before creating a new thread, the application searches its own copy of all messages sent on the thread, including those in the request that hit the trigger. The build's latest result still says `"running"`, so no new thread is created.

**Off the thread.** The application now sends the whole conversation without `thread`. The edit stays, the original messages come first, and the block follows them. Because the block has a summary, only the build call and its latest result count toward input tokens out of those earlier messages. Claude still receives both.

**The build finishes.** Its last `tool_result` is accepted as usual, which would also be true had the block held no summary. The application keeps the original messages and stays off the thread.

**Second compaction.** A later response contains another `compaction` block. It has a summary, and no call was running at it, so all messages before it can go. The application first checks those messages for `tool_addition` and `tool_removal` blocks, since dropping them undoes those changes.

**Back on a thread.** A create request starts the new thread from this second block, and the agent continues from the first response `id`.